Priya maintains a release script that uploads new builds of her company's internal Claude plugin. When an upload fails, the script prints only the HTTP status, and a bare 400 tells her little.

Her script calls Create Plugin Version (`POST /v1/organizations/plugins/{plugin_id}/versions`) in the Plugins API. That API serves Claude Enterprise organizations only; Claude Platform (Claude Console) organizations and those with HIPAA readiness enabled cannot use it. The endpoint names its specific failures in the response body, in the field `error.details.error_code`. Three different codes share status 400, so logging that field separates cases that the status alone lumps together. Other values include `skill_name_taken` (409) and `registration_pending` (503).

Priya should also keep a fallback branch, because this method, like any method in the Claude API, can return the general HTTP errors as well.